Olu is a student setting up automation for a robotics club's repository. He heard that Claude's GitHub integration comes with built-in helpers for talking to GitHub and handling files, so he assumes they are ready to use with no further setup.

He is half right. Claude Code Action, the GitHub action that runs Claude on pull requests and issues, automatically configures two MCP servers, which supply Claude with additional tools:

1. **GitHub MCP server**, for GitHub API operations
2. **File operations server**, for advanced file manipulation

Being configured is different from being permitted. Tools from these two servers still need to be explicitly allowed via the `claude_args` input with the `--allowedTools` flag. Olu does not have to set up either server himself, but he does have to list the tools he wants from them under `--allowedTools` in his workflow file.